Memory in the Claude app introduces new safety considerations, Anthropic said when launching it on September 11, 2025. The company designed the feature to be useful in work settings while avoiding sensitive conversations and topics. It also took a phased approach that started with teams at work, and it said it would continue to evaluate and test how memory works across the different ways people use Claude before expanding availability.